**Listing what is permitted instead of what is banned**

There are two ways to screen commands that Claude requests through the bash tool (`bash_20250124`, Claude API) before your application runs them. Enumerating forbidden commands, a blocklist, lets through anything its author did not foresee. Enumerating permitted commands rejects everything else. Screening of either kind comes on top of running the session in a container or virtual machine, which remains the real control. For the validation layer itself, the recommended choice is the second approach, known as an allowlist.